An organization with an Anthropic commitment may be able to direct part of it toward an exposure management product, provided the organization is eligible. The purchase channel is Claude Marketplace. One product offered there on these terms is Tenable Hexa AI, which is powered by Claude and serves as the agentic AI engine of the Tenable One Exposure Management Platform.